One connected tool, the Claude Haiku model and every available language are what a person on the Free plan gets when talking to Claude aloud. A paid plan lifts the single-tool limit, so that all connected tools can be used, and opens an expanded set of models. Spoken conversations are counted against the user's regular usage limits. These are the terms that Anthropic announced for Claude's voice mode on July 23, 2026.